A real-estate listing agent on the Claude API fills web forms, is forced to call a pricing function on each run, reuses stored reasoning across jobs, and consults Claude Opus 4.8 for a second opinion. Its developer is moving it from Claude Sonnet 5 to Claude Sonnet 5.5 and already knows that `thinking: {type: "disabled"}` returns a 400 there.

Four more breaking changes in Claude Sonnet 5.5 apply. A forced `tool_choice` returns a 400, so the pricing call can no longer be compelled. Thinking blocks are tied to the model and the conversation, which rules out reusing them across jobs. Computer use on the Claude API and Google Cloud needs the `computer_toolset_20260801` toolset for the form filling.

The second opinion comes through the advisor tool, which on Claude Sonnet 5.5 rejects Claude Opus 4.8, Claude Opus 4.7 and Claude Sonnet 5 as advisors. A different advisor model is required.